On his first day at a game studio, Tomás signs in to the organization from his terminal, and afterward Claude Code won't start. A colleague at the next desk, whose computer has its own provider configured, has no such trouble.

The studio manages Claude Code in the terminal from the Enterprise Admin Console, and its gateway connection uses the `broker` sign-in flow, meaning the operating system's Microsoft Entra sign-in component. Claude Code can't use that broker. While **Allow Claude Code to sign in with the browser instead of the Entra broker** is off, Claude Code can't reach models through the gateway, and the same is true of an Amazon Bedrock proxy. Once a developer has signed in to the organization, Claude Code starts only if that computer sets a provider itself. Tomás can ask an administrator to turn the switch on so that Claude Code signs in with the browser.